**Q: Claude for Microsoft 365 add-in, skill from our bootstrap endpoint won't load, `reason` is `TypeError`. Bug in my skill file?**

Probably not. In the add-in's `Bootstrap skill failed to load` warning record, sent to your OpenTelemetry collector, `TypeError` usually means that the browser handed the add-in no response or only part of one. Check three causes: the network blocks the file's host, the CORS headers are missing, or the server redirects. A skill `url` must allow CORS for `https://pivot.claude.ai` and must not redirect. A bad address has its own value: `url_refused` means that the skill entry's `url` is not a valid HTTPS URL.